**Q: I figured a fallback model gets an exact copy of whatever the first Claude model refused. Now my fast mode retries return 400s. Was I wrong?**

Yes. On Claude Platform, a refused request may need changes before a fallback model (the one taking over) handles it. Speed is one case: with client-side fallback, an entry that omits `speed` retries a fast mode request at `"fast"`, which returns a 400 error on a model with no fast mode. Set it to `None` in the Python SDK, not `"standard"`:

```python
from anthropic import Anthropic, BetaRefusalFallbackMiddleware

client = Anthropic(
    middleware=[
        BetaRefusalFallbackMiddleware([{"model": "claude-opus-4-8", "speed": None}]),
    ],
)
```

With this client, a refused fast mode request goes to Claude Opus 4.8 at standard speed. Anthropic's "Fallback models" reference covers what to change in a request when another model takes over.